**Asking to be considered for zero data retention on Fable models**

An organization that wants to be considered for zero data retention (ZDR) with Claude Fable 5, Fable 5.1, or Fable 5.2 can submit the form at https://claude.com/form/enterprise-frontier-safeguards. The form is a request for consideration. Eligible organizations also hear directly from Anthropic or from their cloud provider. Both routes concern the same arrangement: the limited-time ZDR option for an eligible customer's own internal business applications, which serves as a transition to Enterprise Frontier Safeguards (EFS).